**No display size in the toolset entry**

The browser toolset of the Claude API has no declared display dimensions. Its entry in a Messages API `tools` array names the type:

```json
{ "type": "browser_toolset_20260801" }
```

Supported models such as `claude-opus-5-6` infer the viewport size from the screenshots that your application sends back. Since those images are the basis for the inference, the executor (your code that runs browser calls) should return all of them at one consistent size.